An IT administrator at a radiology network is ready to roll out cloud work and has several switches open in browser tabs, unsure which comes first.

After the unified HIPAA configuration is applied to a Claude Enterprise organization, an Owner waits one hour and then follows this order:

1. Unified Claude, which combines chat and Cowork: go to Organization settings > Capabilities, make sure chat and code execution are on, then turn on Chat and Cowork unified.
2. Cloud sessions and Remote Control: go to Organization settings > Claude Code and turn on cloud sessions before Remote Control.

With custom roles, each role must also be checked to confirm that it includes the feature. Once unified Claude is on for a member, their new tasks run in the cloud and they can't start a new Cowork (local mode) task. He should turn on only what his organization's policies allow.